Typed exceptions in the Anthropic PHP SDK, the subclasses of `Anthropic\Core\Exceptions\APIException` thrown for error responses, are raised only after the entire middleware chain has returned. Inside a middleware, `$next` (the closure that runs the rest of the chain and sends the request) gives back a response for every HTTP status. A 4xx or 5xx is therefore an ordinary response object at that point, and the middleware may inspect it or return a different one.

```php
$response = $next($request); // a response even for 4xx or 5xx
return $response;            // or return a replacement
```